Isolating subprocesses and capping script runs were both addressed by Claude Code 2.1.98 on April 9, 2026. Subprocess sandboxing, which used PID namespace isolation, was added for Linux and was active on the condition that `CLAUDE_CODE_SUBPROCESS_ENV_SCRUB` was set. Restricting how many times scripts could be invoked within a single session was handled by a separate environment variable, `CLAUDE_CODE_SCRIPT_CAPS`.